Before inspection starts in Claude Enterprise's Inference hooks, a confirmation dialog repeats how failures of the AI security server will be handled, which is **Allow the request** unless you changed the default set when the endpoint was first saved. A first run that judges live traffic but blocks nobody needs **Shadow mode** selected as the **Mode** ahead of that step. Halting every check later costs none of the saved configuration. The control behind both the start and the stop is **Enforce verdicts**.